**Where does Claude Desktop on 3P keep the agent helper on a Mac?**

The agent helper is the signed binary that runs chats, tasks, and Code sessions. For Claude Desktop on third-party (3P) on macOS, you'll find it here:

```
~/Library/Application Support/Claude-3p/claude-code/<version>/<build-id>/claude.app/Contents/MacOS/claude
```

In that path, `<build-id>` is a 12-character folder name that varies from one helper build to another. If you're looking at a standard (non-3P) install, the base folder is `~/Library/Application Support/Claude/` rather than `Claude-3p`, and the subpath beneath it is the same.